The minimum deprecation window in SEP-2596, the Model Context Protocol (MCP) feature lifecycle policy created 2026-04-17, is a floor and not a deadline. It sets how many months a feature must stay Deprecated before it is eligible for removal. When the window ends, nothing is removed automatically: the Core Maintainers decide on removal during release preparation, and a feature may stay Deprecated for much longer than the minimum.